Noor runs marketing operations for a gym chain, and her developer needs to move a phone number from last season's text-message effort to the new one in Zoom.

The SMS Campaigns tag of the Zoom Number Management API has four operations, listed in the Zoom plugin of Anthropic's `anthropics/knowledge-work-plugins` repository:

```
GET    /number_management/sms_campaigns                                listAccountSMSCampaigns
GET    /number_management/sms_campaigns/{smsCampaignId}                GetSMSCampaign
POST   /number_management/sms_campaigns/{smsCampaignId}/phone_numbers  assignCampaignPhoneNumbers
DELETE /number_management/sms_campaigns/{smsCampaignId}/phone_numbers  unassignCampaignPhoneNumber
```

The first GET lists SMS campaigns and the second gets one campaign by its `smsCampaignId`. On the `phone_numbers` path, POST assigns a phone number to a campaign and DELETE unassigns it. The developer can list the campaigns, send DELETE on the old campaign's `phone_numbers` path and POST on the new one's, using the base URL `https://api.zoom.us/v2`.